Kwame's research assistant loads many skills and tools, and he suspects that they take up much of the space the conversation has available. His current estimate comes from counting characters in a log file.

The TypeScript Agent SDK offers a real breakdown. `getContextUsage(opts?)` on the `Query` object returns an `SDKControlGetContextUsageResponse`, which divides the session's context window usage by category, skill and tool.

```typescript
// q is the Query returned by query()
const usage = await q.getContextUsage();
const brief = await q.getContextUsage({ detail: "summary" });
```

With the default `detail`, the response includes the data that the `/context` command shows in an interactive Claude Code session. Those numbers are computed with token-counting API requests that don't appear in the message stream, so Kwame's message log won't show them. The `detail` option, which accepts `'summary'` or `'full'`, requires Agent SDK v0.3.257 or later.